**Resolving relative paths inside a skill**

A skill's instructions can refer to a file by a relative path such as `scripts/evaluate.py`, and a skill can bundle resources that the agent has to enumerate. Both tasks need a starting folder. An agent implementing Agent Skills obtains it by taking the `location` field, which holds the absolute path to `SKILL.md`, and moving up to the directory that contains the file. The value can be computed on demand from that field, and it is called the skill's base directory.